**Q: How is an initiation report from the initiating-coverage skill organized, and how long is each part?**

A: The quality checklist for this skill, in the equity-research plugin of anthropics/financial-services, places the Table of Contents on page 2. It then lists Investment Thesis & Risks (3-5 pages), Company Overview (6-12 pages), Financial Analysis & Projections (10-15 pages) and Valuation Analysis (8-12 pages). Two further parts are sized by word count. The Assumptions section runs 2,000-3,000 words and documents all projection assumptions, while the Scenario Analysis runs 1,500-2,000 words with Bull/Base/Bear parameters. The report also needs appendices, which include a Data Sources & References page.